**I've got my rubric in a string constant. How do I hand it to a Managed Agents session from TypeScript?**

Put it in the `content` field of a `rubric` object with `type: "text"`, inside a `user.define_outcome` event. That event gives a Claude Managed Agents session a deliverable: the harness grades each iteration against the rubric, and the agent revises until it passes.

```typescript
const STARTER_RUBRIC = `- Output is a single report.md in /mnt/session/outputs/
- Every claim cites a source URL
`;

await client.beta.sessions.events.send(session.id, {
  events: [
    {
      type: "user.define_outcome",
      description: "Write a competitor-pricing report as report.md",
      rubric: { type: "text", content: STARTER_RUBRIC },
      max_iterations: 5,
    },
  ],
});
```

`description` states the job. `max_iterations` is optional, defaults to 3 and tops out at 20. This event replaces `user.message` as the kickoff, so don't send both. A pricing job that reads live prices also needs `web_search` and `web_fetch` enabled on its agent.